**How do I construct a JSON schema by hand in the Claude Java SDK when it doesn't come from one of my classes?**

Start from `JsonOutputFormat.Schema.builder()`. This builds a raw schema for structured outputs, which make Claude's response follow the schema you send. Every schema key goes in through `.putAdditionalProperty(key, JsonValue.from(value))`, and the value can be a string, map, list or boolean. The names look alike, so keep them apart: `putAdditionalProperty` is the builder method for any key, whereas `additionalProperties` is the schema keyword that you set to `false` on each object.

```java
import com.anthropic.core.JsonValue;
import com.anthropic.models.messages.JsonOutputFormat;

Map<String, Object> properties = new LinkedHashMap<>();
properties.put("name", Map.of("type", "string"));
properties.put("email", Map.of("type", "string"));

JsonOutputFormat.Schema schema = JsonOutputFormat.Schema.builder()
    .putAdditionalProperty("type", JsonValue.from("object"))
    .putAdditionalProperty("properties", JsonValue.from(properties))
    .putAdditionalProperty("required", JsonValue.from(List.of("name", "email")))
    .putAdditionalProperty("additionalProperties", JsonValue.from(false))
    .build();
```